**Wanting more cases or more spend after round three**

An agent tuning a Claude-powered app may decide, a few rounds in, that the eval needs different cases or that the budget should grow. It cannot make either change alone and has to consult the user. It also cannot open a transcript from outside the train split, at any point. These two limits are the fixed rules of the analyze, apply, run, record cycle known as the hill-climbing loop.